Inside a `pending` spend limit increase request, the `spend_summary` field supplies live context for the decision. It shows the requesting member's current effective spend limit, which is the limit that actually applies to them, along with their period-to-date spend. The Claude Enterprise Spend Limits API normally includes it on pending requests. It might still come back `null` when the summary could not be computed, so client code should check before reading from it.